# Handoff memo: what to arrange with your cloud administrator before the first `terraform apply`

The Anthropic Terraform provider depends on cloud-side setup that must already be in place. Send the request that matches your platform.

**For Claude Platform on AWS, ask for:**

- A first workspace, which is created in the AWS Console, along with its ID and its AWS region.
- The AWS account ID.
- AWS credentials that carry the permissions in the platform's IAM policies.

Those answers fill in a block in which all four arguments are required. Everything except `platform` below is a sample value:

```hcl
provider "anthropic" {
  platform       = "aws"
  aws_region     = "us-west-2"
  aws_account_id = "123456789012"
  workspace_id   = "wrkspc_01AbCdEf23GhIj"
}
```

**For Claude Models on Google Cloud (Anthropic managed), ask for:**

- An IAM role on the Google Cloud project for the account that will run Terraform. The provider authenticates through Application Default Credentials, so the role belongs on whichever account stands behind them.
- The `roles/claude.admin` role, if the configuration contains resources that act on the whole organization. `anthropic_workspace` and `anthropic_external_key` are two such resources.

**For Claude Managed Agents on Amazon Bedrock, ask for:**

- Any IAM roles you need, because the provider won't create them.
- The Amazon Bedrock project, if you plan to use one other than `default`. The provider doesn't create Bedrock projects either.
- The exact project ID, which starts with `proj_`. Copy it carefully into `workspace_id`, since the provider never checks whether the project named there exists.